Kenji, an HR coordinator, wrote his whole twelve-step onboarding checklist into the standing rules he gave Claude Cowork, right beside "keep replies short". Now the checklist sits behind every task, including ones unrelated to hiring, and a colleague wants a copy of it.

The two kinds of text have different homes. Instructions are background rules that Claude follows on every task, regardless of what the user is working on. A Skill is an instruction file for one specific kind of task; it loads only when relevant and can be shared with teammates. The rule of thumb is that general rules go in Instructions and a repeatable process goes in a Skill. So "keep replies short" stays in Instructions, while Kenji moves the onboarding checklist into a Skill and shares that Skill with his colleague.